The report from an eval health audit has a narrow purpose: to surface things worth a second look. It does not grade the work of the person who built the eval, the test suite that compares Claude models, prompts or configurations. That person almost always has context the auditor lacks, such as a constraint, a deadline or a deliberate trade-off. Phrases like "something worth looking at is..." and "you might consider..." therefore suit the report better than "this is wrong."